An accounting software team writes skills for its agents, each with a `SKILL.md` file. Its naming convention strings together region, department, and task, which yields names of about 90 characters, and some descriptions run to 1,500 characters. A developer is about to abbreviate everything by hand.

On a self-hosted Claude Managed Agents server, both lengths are configurable. `skills.max_name_chars` (`CMA_SKILLS__MAX_NAME_CHARS`) is the longest `name` that a `SKILL.md` file can have. It defaults to `64` and can be raised as far as `255`. `skills.max_description_chars` (`CMA_SKILLS__MAX_DESCRIPTION_CHARS`) does the same for the `description`, with a default of `1024`.

```yaml
skills:
  max_name_chars: 128
  max_description_chars: 2048
```

With those values the team's names and descriptions fit. A name longer than 255 characters would still have to be shortened. The keys go in the server's YAML settings file, followed by a restart of the servers.